While an edited skill or plugin waits to pass its security check in Claude Desktop on third-party (3P), the user keeps working with the version they had before. The app version matters here. On releases older than Claude Desktop 20.12914.0, only plugins keep their previous version, and saving a new version of a skill takes the old one out of use immediately. This behavior applies when an administrator has turned on skill scanning, the feature that looks for signs of malicious skills and plugins.